Someone browsing the Claude marketplace for a plugin tied to observability, error tracking or incident management will find those three terms in one listing, next to cloud hosting, real user monitoring, AI SRE and an MCP server. The listing that names this set of offerings belongs to Better Stack, a plugin with an "Add to Claude" button on its marketplace page.